The treasurer of a community theater asks to be told when the playbill-writing tool fails over a payment problem. The volunteer developer knows that the Claude API answers with a 402 `billing_error` in that case, but finds no exception class for 402 in the TypeScript SDK.

Some statuses have no dedicated class. The approach is to catch a broader class and compare the status it carries:

```typescript
try {
  await draftPlaybill(); // the tool's own Claude call
} catch (err) {
  if (err instanceof Anthropic.APIError && err.status === 402) {
    notifyTreasurer();
  } else {
    throw err;
  }
}
```

The class and the field differ by SDK. TypeScript uses `APIError` with `status`. Python uses `APIStatusError` with `status_code`. C# uses `Anthropic4xxException` with `StatusCode`. Since these broad classes also match other errors, the comparison is what singles out the 402, and everything else is passed along.